**Reusing a worktree name in Claude Code**

A git worktree is a separate working directory with its own files and branch that shares history with the main checkout. Claude Code creates one when you run `claude --worktree <name>`, by default on a branch called `worktree-<name>`. Passing a name that already exists does not produce a second worktree: Claude Code opens the existing one. It can also stop with an error that contains `belongs to a different repository` or `is a leftover worktree`.

A reopened worktree starts either at its old tip or reset to the repository's default branch. The reset requires the `worktree.baseRef` setting to have its default value, `"fresh"`, and all four of these conditions must hold:

1. The sandbox is not restricting file writes in the session, and neither the worktree's nor the main checkout's `.claude` settings files enable it.
2. Git reports no uncommitted changes and no untracked files. Gitignored files are not counted.
3. The worktree is still on the branch that Claude Code created for it.
4. It has no commits of its own, or its work was merged, meaning that its remote branch is deleted and its non-merge commits are already on the default branch.

Claude Code skips the reset in other cases as well, for example when it can't verify the worktree's state or when the name is a pull request or merge request reference.

A name is riskier to reuse after you have deleted its worktree with `git worktree remove`. Claude Code then overwrites the `worktree-<name>` branch and does not check for unmerged commits, so push or merge them first. If commits have already gone missing, ask Claude to search for them with `git fsck --no-reflogs`.